Six exit codes from an nf-core pipeline point to a shortage of memory: 104, 134, 137, 139, 143 and 247. For 137 or 143 the suggested value is `--max_memory '32.GB'`, rising to `'64.GB'` when the data is whole-genome sequencing (WGS). For the other four no figure is given, only the instruction to increase `--max_memory`. This mapping appears, with credit to the nf-core docs, in the troubleshooting reference of the nextflow-development skill in Anthropic's bio-research plugin.